Scheduling a new meeting means finding mutual availability, a time that is open for everyone attending, and preparing for one can mean reviewing its attendee list and details. Both are among the uses claimed for linking a calendar to Claude, alongside coordinating schedules across multiple people, understanding what's coming up, and keeping a calendar managed by creating or updating events. All five uses come from the Google Calendar listing in the Claude marketplace, which describes the connection as useful for each of them.